An engineer at an appliance repair company converted the troubleshooting specialist into something the main agent calls and gets an answer from. The eval score fell, and he has a pile of traces with no idea what to look for.

Step 4 of the skill in Anthropic's single-agent-loop-kit names three usual causes of a worse score after a subagent becomes a tool. The first is a tool description that does not say when to call it. The second is a required fact left out of the call, such as a serial number the subagent cannot work without. The third is a result that the main agent repeats without its caveats. To check the last two, the step has the reader confirm that the call carried every needed fact, then count the caveats in the result and in the reply.